An engineer on a QA team is writing a Python bot that walks through his company's checkout flow after every deploy, with Claude choosing the clicks. He has sketched a long `if`/`elif` chain to dispatch each browser action and a loop to feed results back, and he wonders whether all of that has to be written by hand.

For the Claude API's browser use tool, which lets Claude drive a browser that the application runs, the recommended starting point in Python and TypeScript is the SDK's browser toolset class. The class is in beta. The SDK's tool runner, also in beta, can drive it, so he begins there instead of handling each browser tool call himself. Handling the calls manually remains an option.

The class is documented at `https://platform.claude.com/docs/en/agents-and-tools/tool-use/browser-use-sdk.md`.